# Design note: which names Claude Code's usage telemetry carries in Claude Desktop on 3P

Claude Code in Claude Desktop on third-party (3P) sends usage telemetry as part of the non-essential category, whose key is `disableNonessentialTelemetry`. The destination is `api.anthropic.com`. Because it is sent from outside the agent's sandbox, `allowedEgressHosts` needs no entry for it, but the perimeter firewall should allow the host while the category is on.

Names are treated in four ways.

**Sent as they are.** This covers skills, slash commands, and plugins. It also covers a marketplace found in the device's Claude Code managed settings and, in Code sessions, a marketplace that a user adds or that a project's Claude Code settings list.

**Replaced with a fixed word.** A plugin that comes from `allowedPluginMarketplaces` or from the `org-plugins/` directory has `inline` reported where the marketplace name would be.

**Hashed.** Each connector's name, each connector's address, and each tool's name are sent as hashes. A hash doesn't guarantee secrecy, since a correct guess of a name or address can be matched to it. Names can go unhashed for a connector that Anthropic lists publicly, or when a user runs a slash command that the connector provides. In the Claude tab, hashing of connector and tool names needs Claude Desktop 18.19841.1 or later.

**Reduced.** A model appears as a placeholder word or as the Claude model's name, so the ID `acme/claude-opus-4-6` becomes `claude-opus-4-6`. Two streams can still carry the ID as entered: usage metrics for the organization's own reports, and usage telemetry from versions before 20.24353.0. In those, the AWS account ID inside an Amazon Bedrock ARN is masked, on version 18.19841.1 or later.